With the Jitter connector from the Claude marketplace, Claude can do three kinds of work in the Jitter motion design platform. It can create new Jitter files and animations from ideas and briefs. It can browse, inspect and edit files and animations that already exist. It can also capture screenshots of artboards or layers, which serve as previews of the results.